A bank or a payment provider may ask a business to explain activity on its account, for instance where funds came from, what a payment was for or a beneficiary that is new, or it may want supporting documents. Answering that kind of request for information is the task of orla-recipe-bank-request-reply, one of the finance skills in the Claude marketplace plugin Orla Finance Ai Recipes.